# Choosing between `listSessions()`, `getSessionInfo()` and `getSessionMessages()`

The TypeScript Agent SDK (`@anthropic-ai/claude-agent-sdk`) has three functions for reading past sessions. The right one depends on whether you already hold a session ID and whether you need metadata or the conversation itself.

**You don't know the session ID yet.** Use `listSessions()`, which discovers past sessions and resolves to an array of `SDKSessionInfo` objects containing light metadata. Set `options.dir` to stay within one project directory, or omit it to cover every project. Add `options.limit` to set the maximum number of sessions returned. Neither option has a value by default.

**You have the ID and want metadata only.** Use `getSessionInfo()`. It reads the metadata of that one session without scanning the full project directory. The result is a single `SDKSessionInfo`, or `undefined` when the session isn't found, so check it before use. Its `options.dir` is the project directory path, and all project directories are searched when it is absent.

**You have the ID and want the conversation.** Use `getSessionMessages()`, which reads user and assistant messages from the session's transcript. The session UUID is a required first argument, and `listSessions()` is the way to find one.

```typescript
function listSessions(options?: ListSessionsOptions): Promise<SDKSessionInfo[]>;

function getSessionInfo(
  sessionId: string,
  options?: GetSessionInfoOptions
): Promise<SDKSessionInfo | undefined>;

function getSessionMessages(
  sessionId: string,
  options?: GetSessionMessagesOptions
): Promise<SessionMessage[]>;
```

As an illustration, a history screen could call `listSessions()` to fill its list, `getSessionInfo()` to refresh the title of one known row, and `getSessionMessages()` once someone opens that row to read it.